**Agent loop: a decision, then execution**

In the agent loop of Claude Managed Agents (beta), Claude works out from the user's message which tools to use, and the platform then runs those calls. The agent definition sets the model and the available tools. This Python SDK example uses `claude-opus-5-6` with the prebuilt toolset (bash, file operations, web search, and more):

```python
agent = client.beta.agents.create(
    name="Coding Assistant",
    model="claude-opus-5-6",
    system="You are a helpful coding assistant. Write clean, well-documented code.",
    tools=[{"type": "agent_toolset_20260401"}],
)
```

Here `claude-opus-5-6` makes the tool decisions, and Claude Managed Agents carries them out.